The worked example in the downtime record contract of Anthropic's claude-for-manufacturing plugin is a sample YAML record of a spindle failure that has been diagnosed while the technician has not yet finished. It illustrates how `breakdown-diagnosis` encodes an ongoing stoppage for `daily-production-report`: the end time and duration are null, the diagnosis is advisory, and the technician step is pending. These are the fields that carry the pattern:

```yaml
ended_at: null
duration_minutes: null
source_system: breakdown_diagnosis
safety_flagged: false
safety_reason: "none of the safety triggers shown"
diagnosis_state: advisory
technician_step: pending
```